**Q: I'd love to try the "Picking the Right Model" exercise, but honestly I haven't built an eval of my own yet. Am I stuck?**

No. Option B of this Code with Claude workshop uses Sierra's tau2-bench, airline domain, as a stand-in. To install it, open Claude Code in the workshop folder and paste:

> Read TAU_BENCH_SETUP.md and follow the instructions in the file.

Once the smoke test passes, run `cd tau2-bench`, open Claude Code there, and call the workshop's `eval-audit-and-sweep` skill:

> Use the eval-audit-and-sweep skill. Skip the audit for now and do a sweep for this eval (taubench airline).

The sweep runs the eval across models and the extended thinking and effort settings.